**A developer with a theory:** I'm fairly sure the `/v1/compliance/apps/chats/files/*` endpoints of the Claude Compliance API reject anything Claude generated. I sent one such ID and got `Invalid claude_file_id format`. Correct?

**Answer:** Only partly. The rejection depends on the form of the ID. A chat message's `generated_files` array holds two forms: the file endpoints accept `claude_file_...` and return that 400 `invalid_request_error` for `claude_gen_file_...`.

The file endpoints take:

- IDs from the `files` array
- project file IDs, including `claude_proj_file_...`
- `claude_file_...` IDs found in `generated_files`

For content or metadata, the simpler rule is to send every ID from `generated_files` to `/v1/compliance/apps/chats/generated-files/*`, which accepts both forms.